**Profile review: notes to a colleague before he shares his Claude profile link**

Daniel, I went through your plan for a public Claude profile. Profiles are in beta on Ultra plans, and making one public needs Pro, Max, or Ultra in a supported region. If you see "Your profile is private. Making it public isn't available for your account," your plan or region may be the cause, and you can keep the username anyway.

**Bio and name.** Your draft bio is over 300 characters, and the cap is 280. Drop the @ from the name field too, since the optional name allows up to 50 characters and no @ sign.

**Links.** You listed two websites, but a profile holds one link each for X, Threads, GitHub, and a website. Settle on the GitHub link before clicking "Verify" and signing in to GitHub, because changing or removing it clears the check mark. The mark lasts 90 days, and then you can verify again.

**Photo.** Uploads must be PNG, JPEG, or WebP, up to 10MB, and an avatar is the alternative. Either one becomes your Claude account photo. If "Your photo can't be used on a public profile" appears, choose a different photo and retry.

**What visitors get.** Others can see your username, name, photo, bio, links, achievements, collections, and added artifacts with view, reuse, and heart counts. Signed-out visitors don't get the name, photo, or heart counts, and profiles can't be viewed in some regions. For the achievement you wanted off the page, open your achievements and select "Hide from your profile."

**Link previews.** A preview can include your name, username, view and artifact counts, up to two artifacts, and a chosen avatar, but never an uploaded photo. Finish editing first, because other apps may keep the preview after you change the profile or make it private.